**Code review: response handling in a Python async tool loop for the Claude Messages API**

The change under review adds a loop, written with the Anthropic Python SDK, that runs a slow `run_tests` tool in the background and answers a quick `list_packages` tool immediately. An async tool is one whose work continues after the application first answers the call. The reviewer left three comments.

**1. Only the first tool call is processed.** The draft stops reading after it finds one `tool_use` block, the block in which Claude asks for a tool. Claude can request several tools in the same response, which is called parallel tool use, and async tools can be among them. Please iterate over all the `tool_use` blocks, since a test run and a package listing may arrive together.

**2. The quick tool goes through the background executor.** A call that completes at once only requires reading its `tool_use` block and replying with a `tool_result` block. Keep the background path for `run_tests`. If the quick tool fails, answer it with a `failed` result and keep the loop alive.

**3. Early stops are ignored.** Stop reasons such as `max_tokens` and `refusal` bring the loop to an end early, and the draft has no handling for either. Add it, and make sure cleanup always happens:

```python
try:
    run_loop()
finally:
    end_running_calls()
```

Here `run_loop()` is the application's request loop. `end_running_calls()` is its cleanup function, which adds unsent final results to the `messages` conversation list, stops the work of every running call, and records a `tool_result` with `"status": "failed"` for each. The cleanup sends no request, and its results matter once `messages` is saved and the conversation is sent again.